The `single-agent-loop` skill in Anthropic's single-agent-loop-kit repository allows no merge, fold or tool conversion until the eval has a task for every production chain (a set of agents that run together) that includes the agents being changed. That task must grade the end of the chain. `scripts/chain_coverage.py` checks coverage, and Claude checks grading by reading the task. A chain with no task has no way round it. A gap in the map of other expected breaks is the person's call. If they proceed, Claude writes the gap in `change.md` and says at the check-in that the result says nothing about that break.